`mcpServers` on a TypeScript Agent SDK `AgentDefinition`, the type that configures a subagent in code, is an optional array of `AgentMcpServerSpec` entries, each specifying one MCP server for that agent. A server created with `createSdkMcpServer()` does not belong here; put it in the `mcpServers` field of `Options`. If you pass that server object in the agent's field, TypeScript Agent SDK v0.3.327 or later ignores it and emits a `CLAUDE_SDK_AGENT_IN_PROCESS_SERVER` warning.

```typescript
// Field of AgentDefinition
mcpServers?: AgentMcpServerSpec[];
```